Hosts on a podcast-prep tool paste in hours of transcripts and ask questions against them, with the transcripts cached. When a question is refused, the tool resends it to a second Claude model, and the invoice then shows the same transcripts paid for as a cache write a second time.

Fallback credit, a beta feature of the Messages API on Claude Platform, removes that duplicate charge. The refusal carries a token in `stop_details.fallback_credit_token`. A retry that passes it in the `fallback_credit_token` parameter is billed as though the conversation had run on the fallback model all along. Both requests need the `fallback-credit-2026-07-01` beta, and the retry must reach a permitted fallback model within 5 minutes. Only what the first model read from its cache is credited, and some refusals come without a token.